`access_denied` is not evidence that a person pressed decline. In signing in with Claude (a Beta Service), the redirect carries this error both when the person declined and when they can't approve the request. Some people can't approve any sign-in request, such as a person who belongs only to Claude Enterprise organizations when one of those organizations has verified their email domain. Tell the person that the sign-in didn't complete, and give them another way to log in.